**Confirming that a customer carries an EFS mark**

To verify that a customer was marked as eligible for Enterprise Frontier Safeguards (EFS), inspect the marks on their Claude Platform user profile. One typed `unspecified` is valid, since marks made in the Claude Console may look that way. The field is `policy_attestations` (Java and PHP: `policyAttestations`; C# and Go: `PolicyAttestations`). An empty value is inconclusive when the right beta is missing, so retrieve the profile with `platform-efs-attestation-2026-11-05`.